A studio ships one class booking app under the branding of 40 different gyms, each with its own bundle ID, all under the studio's Apple team. The plan is to register the whole lot with Anthropic in one go.

That plan hits a ceiling. With App Attest in Claude for Foundation Models (the beta Swift package for Apple's OS 27 betas), apps are registered in the Claude Console as an app integration. One integration takes an Apple Developer Team ID and up to 32 bundle IDs, so 40 gym apps need more than one integration.

How the studio groups them matters for a second reason. Revoking an integration is permanent and covers every bundle ID in it. If a single gym's app has to be shut off, all apps sharing that integration lose access too, until they are updated with a new integration's client ID in `.appAttest(clientID:)`.